# Prompt review: two Claude Tag monitoring messages

A teammate drafted two Slack messages for Claude Tag to use in the team's alert channel. Monitor-watch prompts mention `@Claude` and go in the channel that receives the alerts. Claude posts its progress and its findings in the thread.

## Draft 1

```text
@Claude look at the latest alert
```

**Placement.** For a first pass at one alert, reply in the thread where that alert landed.

**Content.** The draft doesn't say what diagnosis means or where the result belongs. Use this version:

```text
@Claude investigate this alert: when it started, what changed around then, and what you'd look at first. Post findings here.
```

Two phrases carry the weight. Asking "when it started, what changed around then" aims Claude's work at diagnosis. "Post findings here" keeps the trail in the alert's thread, where whoever picks up the issue can read it.

## Draft 2

```text
@Claude every morning at 7, check the service dashboards
```

**Content.** The schedule is clear, but the draft gives no output format. A recurring check should name its format in the schedule itself so that each post reads like the others. Add it:

```text
@Claude every morning at 7, check the service dashboards and post one line per service: green, or what's off and since when.
```

Here "one line per service" fixes the shape of every morning's report.